**Thinking blocks, tool calls, then text**

An agent loop asks Claude Opus 5 for a road trip out of San Francisco with two stops, balancing weather and drive time, and gives it a `get_weather` tool. Three kinds of output follow in order. Thinking blocks come first and weigh the trade-offs, tool calls look up each city next, and a text block with the actual recommendation comes last. This sequence results from pairing a tool with adaptive thinking whose display is summarized. In a Python SDK request, with `weather_tool` defining `get_weather`:

```python
thinking={"type": "adaptive", "display": "summarized"},
tools=[weather_tool],
```